Filtering the proxy log of a Claude Enterprise MCP tunnel on Docker Compose can return several `request completed` lines, and you need the one belonging to the connector under test. Take the connector's hostname, which is the route name joined to the tunnel domain, and match it against each entry in the output of this command. The field to compare it with is `request_host`.

```bash
docker compose logs --since 2m mcp-proxy | grep "request completed"
```